A text adventure game sends Claude the same long world description with every player move. Replies feel slow, and the developer pays to process identical lore again and again.

Prompt caching in the Claude API is built for repeated content like this. It caches prompt content and reuses it, cutting costs by up to 90 percent and latency by up to 80 percent. The developer sets a cache breakpoint, a marker in the prompt for caching, after the unchanging lore. Since January 15, 2025, when a breakpoint is set, the API automatically reads from the longest prefix that was previously cached, a prefix being the opening stretch of the prompt. The price of a cache read differs by model, so the game's actual savings depend on which Claude model it calls.